**Whose identity does a Claude billing connection's access token use?**

*Since the customer pays, I figured the token logs me in as them, inside their workspace, for any Claude API endpoint. Right?*

No, identity and billing are separate here. In Claude Platform OAuth, a beta service, the access token of a `billing:attribution` connection authenticates as your own app's operator service account. It runs in your app's default workspace, the setting that the API names `connection_token_workspace_id`.

What ties it to the customer is the bill: a request made with that token on `/v1/messages` or `/v1/chat/completions` is charged to the customer of that connection.

It isn't a general-purpose credential either. The token is accepted only on the endpoints documented for calling Claude with a customer's access token, and every other endpoint refuses it.